**Questions and answers on Anthropic's case for Claude in legal teams**

*What pressure on lawyers did Anthropic describe?*
In "Deploying Claude across the legal industry," published May 15, 2026, Anthropic said the work was getting more demanding. It pointed to matters that were more complex and to clients who expected faster turnaround times.

*Who did Anthropic say was getting ahead?*
The article argued that the firms and legal departments pulling ahead were "the ones embedding agentic AI into how their lawyers actually practice."

*Which Claude product suits a lawyer who spends the day in Word and Outlook?*
Anthropic's article matches Claude for Microsoft 365 to work in Word, Excel, PowerPoint, and Outlook.

*What about a matter that involves many files and applications?*
Claude Cowork is the product the article names for matter-level work spanning files and apps.

*Where do the other two products fit?*
Chat is for chat and research. Claude Platform is for building custom legal applications and deploying them.

*Does Anthropic address the concerns of a firm's technology leaders?*
Yes. The deployment guide for the legal industry that the article introduced answers the questions CIOs and IT leaders ask about hosting, retention, privilege protection, SSO (single sign-on), and audit.